A Model Context Protocol (MCP) extension does not have to become Stable before joining the core specification: a Standards Track SEP can promote it from Beta as well as from Stable. Afterward the extension sits at `specification/archived/<name>` in its `ext-<area>` repository, approval passes from Extension Maintainers to the Core Maintainers, and the core specification's change rules apply. SEP-3392, created on 2026-09-25, lists this as the Core stage. Being Final, that SEP describes the accepted design and omits later protocol changes.